`<use_interesting_fonts>` is the example typography prompt in Anthropic's November 12, 2025 article "Improving frontend design through Skills". It steers Claude toward more interesting fonts by banning five defaults and then suggesting alternatives in four groups: code aesthetic, editorial, technical and distinctive. The part of the prompt that names fonts reads:

```
Never use: Inter, Roboto, Open Sans, Lato, default system fonts

Here are some examples of good, impactful choices:
- Code aesthetic: JetBrains Mono, Fira Code, Space Grotesk
- Editorial: Playfair Display, Crimson Pro
- Technical: IBM Plex family, Source Sans 3
- Distinctive: Bricolage Grotesque, Newsreader
```